A logistics company is opening several warehouses at once. Aisha's integration already registers Zoom Phone emergency service locations one at a time, and she wants to switch to loading them all in a single go. She assumes the write permission she has is enough.

It is not the one listed for that job. In the granular OAuth scopes reference of the Zoom plugin for Claude, which pairs each endpoint with its permission strings (scopes), "Batch add emergency service locations" requires a scope of its own:

```
phone:write:batch_emergency_locations:admin
phone:write:batch_emergency_locations:master
```

Her existing scope, `phone:write:emergency_location` with an `:admin` or `:master` ending, belongs to "Add an emergency service location", the endpoint for a single location. To use the batch endpoint she requests one of the two batch strings above, and she keeps the single-location scope if the integration still adds locations individually.